Gusto data comes with two cautions in the month-end-prep skill of Anthropic's Small Business plugin. First, only processed payrolls are kept: an unprocessed run in the list is a plan, not a payment, and belongs to the `payroll-prep` skill. Second, contractor payments cover US contractors only. The skill tells Claude to say so in the footnote when the contractor row is non-zero, and to say it is absent when the business pays international contractors.